**Attaching the same Claude Tag Bundle twice**

A script may try to attach a Claude Tag Bundle to a Slack channel or Slack workspace where that Bundle is attached already. The beta organization API answers the repeat with the Bundle Target that exists for that attachment. A Bundle Target is the object standing for a Bundle's attachment to a channel or workspace. The endpoint that behaves this way is Attach Bundle, reached with a POST to `/v1/organizations/claude_tag/bundles/{bundle_id}/targets`.